**Q: When a sign-out request fails on the Claude platform, is there a structured field I can read in code, or only a message meant for humans?**

There is a structured field. Each sign-out error in the beta organization Users API has a `details` object that contains the `error_code` string. For the owner error, `details` holds:

```
error_code: "cannot_sign_out_owner"
```

Every error has its own details type, named after the code. `BetaCannotSignOutOwnerErrorDetails` goes with `cannot_sign_out_owner`, `BetaCannotSignOutSelfErrorDetails` with `cannot_sign_out_self`, and `BetaCannotSignOutPrimaryOwnerErrorDetails` with `cannot_sign_out_primary_owner`. The remaining three are `BetaCannotSignOutManagedMemberErrorDetails`, `BetaCannotSignOutMembershipAdminErrorDetails` and `BetaCannotSignOutPrivilegedMemberErrorDetails`. These apply to errors from Sign Out User, `POST /v1/organizations/users/{user_id}/sign_out`.